**Q: I want to hand Claude Mythos 5.2 a large codebase plus some architecture diagrams and have it write a very long review in one call. With a million-token window, can the reply be a million tokens too?**

No, the two limits are separate. The context window of Claude Mythos 5.2 is 1M tokens, while a synchronous Messages API request can generate at most 128K output tokens. Plan the review to fit within 128K. Your inputs are the right kind: the model accepts text and images, so code and diagrams both work. What comes back is text only. Using Claude Mythos 5.2 at all requires an organization verified through Anthropic's verification programs.